A React developer's project uses yarn, yet the running copy of her app that Claude launches starts through npm, and she also wants it on another port. The Code tab of the Claude Desktop app starts preview servers from `.claude/launch.json`, and editing that file changes how the server starts. A basic version looks like this:

```json
{
  "version": "0.0.1",
  "configurations": [
    {
      "name": "my-app",
      "runtimeExecutable": "npm",
      "runtimeArgs": ["run", "dev"],
      "port": 3000
    }
  ]
}
```

To run `yarn dev` instead of `npm run dev`, she sets `runtimeExecutable` to `"yarn"` and `runtimeArgs` to `["dev"]`, then changes `port` to the number her server listens on. The file supports JSON with comments, so she can leave a note explaining the change for teammates.